**Why Claude Code's TPM per user falls as teams grow**

TPM per user, the recommended tokens-per-minute allowance for each Claude Code user in a Claude Console (API) organization, gets smaller as the team gets bigger. It starts at 200k-300k for 1-5 users and drops to 10k-15k for 500+ users. The reason is concurrency: fewer users tend to run Claude Code at the same moment in larger organizations. Because rate limits apply at the organization level and not per individual user, one person can temporarily consume more than their calculated share while others aren't actively using the service.